**Is there a way to hook Claude up to Google Compute Engine, or would I need to build that myself?**

You don't need to build it. The Claude marketplace lists a plugin called Google Compute Engine at claude.com/marketplace/plugins/google-compute-engine. Its listing describes it as an "MCP server for Google Compute Engine," and the page carries an "Add to Claude" link for adding it to Claude. The server comes with 24 named tools, ranging from `create_instance` and `list_instances` to `get_reservation_details`, that cover Compute Engine instances, instance groups, templates, disks and reservations.